Who or what is waiting on Claude, and for what? A person who needs the complete answer waits out the entire task. Someone reading a stream or listening to a voice reply notices the gap before first visible output, which for voice means text and not a tool call. Software with a deadline depends on full calls at a high percentile beating it. A job due at a set time depends on total wall-clock time, run at the concurrency production uses. These four pairings are the usual defaults by kind of application in `/claude-api latency-optimize`.